**Troubleshooting: occasional 400s on Claude Sonnet 5.5 after trimming history**

*Symptom.* An app trims old tool results before resending a conversation to Claude Sonnet 5.5. Some of these requests return a 400 and similar ones succeed.

*Cause.* Preserved thinking binds each `thinking` block to the conversation that came before it, so trimming invalidates the blocks after the edit. With `prefix_mismatch_behavior` unset, a failing request on Claude Sonnet 5.5, Claude Opus 5.5, Claude Haiku 5.5 or Claude Fable 5.1 may get a 400 or may pass, and today's outcome guarantees nothing about the next request. On Amazon Bedrock and Vertex AI, the 400 applies to accounts and projects whose first Claude use there fell on or after August 31, 2026. Older ones may or may not receive it.

*Confirm from existing traffic.* Look for 400s raised by this check. If production sends the `thinking-binding-controls-2026-08-01` beta header without the field, also read the successful responses, which hold one `thinking_mismatch_allowed` entry per failed block.

*Confirm with a probe.* Take a history that the target model generated, edit a turn that precedes a thinking block, and send it with the beta header and no field. Send the unedited version too. A 400 on the edited request alone means that it got the error, and `thinking_mismatch_allowed` entries mean that it got none. An empty array is inconclusive. Status codes from the Message Batches API don't help, because it answers 200 in both cases.

*Fix.* Make the history append-only, or set `prefix_mismatch_behavior`, which opts the request in to enforcement. Code that does neither must cope with both a 400 and a normal response.